**The Recently blocked tab in Claude Code**

**Recently blocked** is a tab in the `/permissions` view of Claude Code. It lists actions that were blocked in auto mode, the permission mode in which a classifier model reviews Claude's actions instead of you. When the classifier blocks something, Claude Code can show a notification, and it adds the action to this tab. From there you can approve the action so that Claude may retry it. An action blocked because the classifier gave no verdict is an exception and isn't listed.